"Cowork for Nonprofits" is a one-hour Anthropic webinar, available on demand. During the session, the presenters build a real nonprofit deliverable live with Cowork, which Anthropic describes as Claude you can hand off work to. They then put that deliverable on a schedule so that next month's version is ready before anyone asks. Anthropic invites attendees to come with a report that their team rebuilds every month and to leave knowing how Cowork can build it for them.